# Code review: printing key and storage activities from the Compliance API

This Python function formats activities already parsed from the JSON of `GET /v1/compliance/activities`. It covers CMEK (customer-managed encryption key) external key configs and External Storage, which is a bucket the organization owns and has registered.

```python
def describe(a):
    if a["type"] in ("org_external_key_updated", "org_external_storage_updated"):
        for u in a["updates"]:
            print("changed", u["type"], u["previous_value"], u["current_value"])
    elif a["type"] == "org_external_storage_created":
        print(a["display_name"], a["user_profile_id"])
    elif a["type"] == "org_external_key_created":
        print(a["provider"], a["user_profile_id"])
```

**The `updates` array is optional.** Both update types can omit it, so use `a.get("updates", [])`.

**Values can be missing for storage.** Entries of `org_external_key_updated` have `current_value` and `previous_value` strings. For `org_external_storage_updated` both are optional, and each is absent when the field has (or had) no value. Read them with `.get()`.

**"changed" overstates the storage case.** A key entry's `type` names the field that changed: `"display_name"`, `"geo"`, `"provider_config"` or `"unspecified"`. A storage entry, with `type` `"display_name"` or `"unspecified"`, lists a field the update set, even if the value stayed the same. Compare the two values before reporting a change.

**Creation fields need guards.** On `org_external_storage_created`, `display_name` is absent if no name was set, and `user_profile_id` (the tagged ID of the bound user profile) is absent for unbound storage. On `org_external_key_created`, the optional `user_profile_id` is null for an unbound key. `.get()` handles both cases.

**`provider` is safe to index.** It is not optional, and it names the backing key management service (KMS) provider as `"aws"`, `"azure"`, `"gcp"` or `"unspecified"`.